**Wrapper and IDE errors in Claude Code**

Wrapper and IDE errors are a category of error that Claude Code does not produce itself. They are printed by the program that launched Claude Code on the user's behalf, such as an IDE extension or an application built on the Agent SDK. Examples include `Subprocess initialization did not complete within 60000ms`, `Claude Code process exited with code N`, and `Could not locate the Claude CLI on PATH`. In each case the message reports the launcher's view of the `claude` process.